**Which npm package has the S3, Redis or Postgres session store for the Claude Agent SDK? I can't find one.**

There is no such package. The Claude Agent SDK for TypeScript offers three reference implementations of `SessionStore`, the interface for keeping session transcripts in your own backend, under `examples/session-stores/` in the `anthropics/claude-agent-sdk-typescript` repository:

- `S3SessionStore` in `s3/src/S3SessionStore.ts`
- `RedisSessionStore` in `redis/src/RedisSessionStore.ts`
- `PostgresSessionStore` in `postgres/src/PostgresSessionStore.ts`

They are not published to npm, are not part of `@anthropic-ai/claude-agent-sdk`, and are not maintained as production code. Copy the directory you need into your project, install its backend client (`@aws-sdk/client-s3`, `ioredis` or `pg`), build a `store`, and hand it to `query()`:

```typescript
query({ prompt: 'Hello!', options: { sessionStore: store } })
```